When a bar prep course lists one set of subjects and the NCBE's current outline lists another, the student should go with the NCBE and let the prep course know about the conflict. That advice follows from a warning that preparing from the wrong subject list cannot be undone afterward, which makes checking exam format and subjects against the NCBE outline the most important thing a student can get right. Both the warning and the advice come from the `bar-prep-questions` skill in Anthropic's claude-for-legal law-student plugin.